**What the target means for `servers/add`**

`servers/add` in the MCP Inspector CLI reads the target differently from methods such as `tools/list`. The positional target or `--server-url` describes the catalog entry being saved, and the CLI does not connect to it. The catalog is the Inspector's file of named servers. In the first command below, `node build/index.js` is spawned and queried, while in the second it is only recorded as the entry `my-server`.

```bash
mcp-inspector --cli node build/index.js --method tools/list
mcp-inspector --cli node build/index.js --method servers/add --server my-server
```